A pooled group budget in Claude Enterprise, the single monthly amount a group shares, pauses usage when it runs out. The pause affects group members who have no other pooled budget left, and it lasts until an admin raises the pool or the pool resets the next month. Billing admins receive email alerts along the way, at 50%, 75%, 95%, and 100% of the pool.